Farah's dashboard reads the result of each headless Claude Code job and marks it red whenever `is_error` is true. Some jobs finish with a `success` result but turn red anyway, after auto mode couldn't check one of their actions.

Setting `CLAUDE_CODE_DISABLE_UNCHECKED_ACTIONS_ERROR` to `1` keeps a `success` result's `is_error` field false when a `claude -p` or Agent SDK run finishes after auto mode couldn't check an action. Claude Code reads it from the launch environment only:

```bash
export CLAUDE_CODE_DISABLE_UNCHECKED_ACTIONS_ERROR=1
claude -p "Summarize the open TODO comments"
```

The exit code is a separate matter. With text or JSON output, `claude -p` can still exit with code 1 if auto mode's safety check doesn't run for the session, so her wrapper script must still handle that. The variable requires Claude Code v2.1.337 or later.